**I thought --add-dir pulled in everything from the other folder, instructions included. Doesn't it?**

It pulls in part of it. When you add a directory to Claude Code with the `--add-dir` flag or the `/add-dir` command, Claude gets read and edit access to its files, and the skills in that directory load. The directory's CLAUDE.md and its `.claude/rules/` files stay unloaded unless the `CLAUDE_CODE_ADDITIONAL_DIRECTORIES_CLAUDE_MD` environment variable is set.

A plain `claude --add-dir ../shared` therefore gives you the files and skills of `../shared`. To get its written conventions as well, launch this way:

```bash
CLAUDE_CODE_ADDITIONAL_DIRECTORIES_CLAUDE_MD=1 claude --add-dir ../shared
```